Every cost number collected while searching for a cheaper Claude configuration against an eval depends on a working prompt cache. A silently invalidated cache makes those measurements inaccurate, so one task precedes the prompt audit and the model × effort walk, then repeats after each lever is moved. It is not a setting to vary in search of savings; it is configuration to get right and keep verifying. That task is Step 0 of the search: caching health.